**`max_tokens` versus a task budget**

`max_tokens` sets a hard limit on the output of a Claude API request. Thinking and text draw from the same allowance, and Claude doesn't write past it. Its scope is one request, so in a tool loop every request has a limit of its own and nothing in `max_tokens` spans the loop. A task budget fills that gap by giving a target for a whole agent loop.